**The Outcomes grader is stateless**

In Outcomes, the grade-and-revise loop of the Claude Managed Agents beta, the grader agent carries no state between passes. Each iteration gets a fresh grader, and that grader re-checks the whole artifact against the rubric, not only the parts the writer agent revised. In the Claude Cookbook run published May 3, 2026, each of the three grading passes on a research brief reported again on all six citations, including passes where the remaining problem was a single rubric item.